# Forum thread: "My ported agent doesn't see the CSV on my laptop"

**dkowal wrote:** I moved a Python agent from the Claude Agent SDK to Claude Managed Agents (beta, header `managed-agents-2026-04-01`) on the Claude API. The tools list is `[{"type": "agent_toolset_20260401"}]` plus one custom tool, and the model is `claude-opus-5-6`. Before, `cwd` and `add_dirs` pointed at my data folders. Where do those options go now? My custom tool reads `sales.csv` from disk without trouble.

**Accepted answer:** Two locations are involved. Under the Agent SDK, the built-in tools ran inside your process and touched your filesystem. Enabled through `agent_toolset_20260401`, the same tools execute in the session sandbox and work against `/workspace`. Your custom tool's function never moved: it still runs in your own process, which is why it finds the file.

`cwd` and `add_dirs` (`additionalDirectories` in TypeScript) are replaced by files that you upload or mount as session resources. Upload the CSV through the Files API and mount it under `resources`.

**dkowal:** And the `CLAUDE.md` files in those folders?

**Reply:** Fold them in by hand. The `CLAUDE.md` hierarchy and `system_prompt` (`systemPrompt` in TypeScript) together become a single `system` string on the agent. The field is `System` in C# and Go and `system_` in Ruby.

**Moderator note:** Both answers follow from who hosts the agent. The SDK runs it in a process you operate, and Managed Agents runs it in Anthropic's infrastructure, so options tied to your machine need an API-side equivalent. Readers on Amazon Bedrock should know that parts of this guidance don't apply there as written.